**How to approach a cross-tab Zoom Cobrowse question with the Zoom plugin for Claude**

These steps use the partner-built Zoom plugin in Anthropic's `knowledge-work-plugins` GitHub repository, which helps plan, build, and debug Zoom integrations.

1. Install the `partner-built/zoom-plugin` directory as a local Claude plugin. The manifest is `.claude-plugin/plugin.json`, and the bundled Zoom MCP connectors are defined in `.mcp.json`.

2. Before using the bundled MCP servers, export bearer tokens for the Zoom surfaces that Claude should use:

```bash
export ZOOM_MCP_ACCESS_TOKEN="your_zoom_user_oauth_access_token"
export ZOOM_DOCS_MCP_ACCESS_TOKEN="your_zoom_docs_mcp_access_token"
export ZOOM_WHITEBOARD_MCP_ACCESS_TOKEN="your_zoom_user_oauth_access_token"
```

3. Pick a slash workflow, which is a command implemented as a skill under `skills/`. The `/start` workflow takes a Zoom app idea and routes it to the right product and build path, while `/debug-zoom` triages a broken Zoom integration.

4. Read the multi-tab persistence example in the plugin's `cobrowse-sdk` skill, `examples/multi-tab-persistence.md`. According to that example, a Zoom Cobrowse session is able to carry on from one browser tab to another, but only if it has been configured correctly and the browser constraints are met. A design that needs a session to span several tabs depends on both conditions.

5. Follow the example's two links, "Features (official)" and "Get Started". The example states the two conditions without naming the settings or constraints involved, and these are the references it gives for further reading.